Warnings at 14, 7, 3 and 1 days, along with overdue flags and a cross-case rollup, help a law school clinic keep track of its due dates in Anthropic's clinic plugin. Working out each date from its triggering event remains the student's task, done under local rules, since the tool only tracks deadlines. In Claude for Law School Clinics, the command that does this tracking is `/deadlines`.